**Q: A bad plugin version went out to our Claude Enterprise members. Which permission lets me point everyone back at the earlier one?**

You need `write:plugins` on an Enterprise Admin API key. In the Plugins API, that scope chooses which version members are served. It also uploads plugins and versions, changes installation settings, and deletes plugins. Its delete power extends to members' personal plugins, so keep that in mind when deciding who holds the key.

The Plugins API's other dedicated scope, `read:plugins`, reads plugins and their settings and downloads plugin files. Since `write:plugins` doesn't cover read endpoints, select `read:plugins` alongside it if your rollback script inspects the plugin before making the switch.